**Questions and Answers: LG CNS's Engineering Choices Around Claude Code**

*Why does LG CNS pass context between stages as files?*
The practice started as a workaround. LG CNS, LG Group's IT services arm, found that preventing quality degradation as context accumulated was its hardest engineering problem in the period before the 1M-token context window and memory features arrived. Its answer was persistent file-based memory, with multiple agents coordinating through file handoffs. Anthropic later shipped natively the capabilities that those patterns anticipated.

*Did a longer context window make the approach unnecessary?*
No. The team continues to treat decomposition and context chaining as core strategy. At enterprise scale, keeping context taxonomy and output consistency intact matters more than raw context length.

*How much scaffolding does LG CNS put around the model?*
Deliberately little. Its harness, the orchestration layer that surrounds Claude Code, is thin and multi-layered, with lightweight layers that handle validation, context scoping and quality checks. Hyosup Bae, Director and Head of Build Center at LG CNS, summed up the philosophy as "Trust the model." He warned that a harness made overly thick in order to prevent every possible failure has two costs: it constrains the model's performance and it increases token consumption.

*How did LG CNS settle on Claude?*
It tested multiple models and used public benchmarks only as a reference point. The main question was task completion, meaning whether a model finishes what it was asked to do. The evaluation covered planning capability, to-do sequencing, tool-calling behavior and error handling, specifically whether a model that hit an error could find another path or stalled.